**Q: Concrete examples of Claude skills for a business team?**

Here are three typical ones. A legal team can run a first-pass contract reviewer that checks a contract against the team's own playbook. A summary formatter can write summaries in your organization's voice. An incident postmortem skill can produce the write-up in your organization's template. In each case the skill, which is a folder of instructions, scripts, and resources that Claude loads when the task calls for it, holds conventions that the team already has: a playbook, a voice, or a template. Claude then runs that workflow the same way each time, so members don't have to restate those conventions in every conversation.